# `anthropic_organization` data source (Anthropic Terraform provider)

`anthropic_organization` is a data source in the Anthropic Terraform provider, which manages an Anthropic organization and Claude Managed Agents resources as code. Its schema consists of two attributes, both read-only and both of type String:

- `id` (String): ID of the Organization.
- `name` (String): Name of the Organization.

The provider is published at the source address `anthropics/anthropic`. It is public beta pre-release software, and Anthropic notes that continued development may bring breaking changes that require updates to a configuration.